**I'm writing a parser for the response. What comes back after a service account is added to a workspace?**

Add Workspace To Service Account, the Claude API's beta method at `POST /v1/organizations/service_accounts/{service_account_id}/workspaces`, returns a `BetaServiceAccountWorkspaceMember` object describing the membership. A 200 response has this shape, shown with placeholder values:

```json
{
  "created_by_actor_id": "created_by_actor_id",
  "implicit": true,
  "service_account_id": "service_account_id",
  "type": "service_account_workspace_member",
  "workspace_id": "workspace_id",
  "workspace_role": "workspace_admin"
}
```

`type` is `"service_account_workspace_member"`. Real service account IDs are tagged `svac_...` and workspace IDs `wrkspc_...`. `workspace_role` holds the account's role in that workspace. Make your parser tolerate nulls in two places: `created_by_actor_id` is a string or null, and `implicit` is a boolean or null.